**"Which of us unlinked the app?"**

A customer's Billing member may get an email saying that an app was disconnected and want to know which colleague did it. Anthropic's message leaves that name out. Such emails reach Admin and Billing members in two situations only: someone in the customer's organization unlinked the app, or the developer's back end ended the connection with an API call. Every other ending is silent. These rules govern connections made through Linked billing, in beta on Claude Platform, and Anthropic doesn't promise that any given email arrives.